A parcel delivery startup moved its "where is my package" chat to Claude Haiku 5.5 for quicker replies. Each exchange is a brief question followed by one tracking lookup through a tool. The developer never looked at any setting beyond the model choice and wonders whether more speed is available.

The setting to check is effort, a level that can be lowered to get faster replies. Claude Haiku 5.5 runs fastest when effort is `low`, and that level is suited to chat and to short tool tasks. The startup's workload matches both descriptions, being a customer support conversation with a single short tool call. For this tracking assistant on Claude Platform, the configuration to use for the quickest answers is Claude Haiku 5.5 with effort set to `low`.